**How Claude gets client credentials for your server**

An identity team lead is reviewing a new MCP server before staff connect it to Claude. The discovery documents load and parse, but she notices nothing in them tells an app how to become a recognized client, and nobody has set up credentials by hand.

That gap matters. The authorization server metadata for a Claude MCP connector should offer one of two mechanisms. It can include a `registration_endpoint`, which is the DCR (dynamic client registration) route. Or it can advertise support for CIMD (client ID metadata documents):

```json
"client_id_metadata_document_supported": true
```

The exception is a connector that uses pre-registered credentials, which needs neither field. Her team therefore has three options: publish a `registration_endpoint`, advertise CIMD support, or use pre-registered credentials. The metadata to inspect is at `/.well-known/oauth-authorization-server` or `/.well-known/openid-configuration`.